If the Worker in the claude-quickstarts Cloudflare Containers demo force-stops and refuses every work item, it is failing closed by design. This variant puts the environment key inside containers where the agent can read it, so it runs nothing until the deployer opts in. After opting in, the deployer sees a logged warning for each container start. The opt-in, which sibling providers in the repository also use for their fallback, is setting `ALLOW_ENVIRONMENT_KEY_IN_SANDBOX = "true"` in `wrangler.toml`.